Claude Opus 5.6 costs $4 input and $20 output per million tokens, defaults to `medium` effort on the Claude API, and has an Oct 2026 knowledge cutoff. Claude Sonnet 5.6 matches it on effort and cutoff at half the price, $2 / $10. Claude Fable 5.2 is priced at $8 / $40, defaults to `high` effort, and has a Jun 2026 cutoff. For all three models, the context window is 1M tokens, max output is 128K, and adaptive thinking, where the model decides how much to think, is always on.